Zoom Meeting SDK authentication involves three token types, according to the bot authentication reference in the Zoom plugin for Claude. The JWT signature initializes and authenticates the Meeting SDK and is always required. The ZAK token authenticates as a Zoom user and is needed only in some situations. The OBF token joins external meetings with user attribution; it is marked as not always required, with the note "required Feb 2026". None of the three is deprecated.